**Ordering around a `clear_at: "next_user_message"` message**

A system message with `clear_at: "next_user_message"` (turn-scoped, beta header `mid-conversation-system-clear-at-2026-08-21`) obeys the same placement rules as any Claude Messages API system message that carries content. Clearing does not relax them: even when it renders nothing, a `user` message directly after it returns a 400 error. An `assistant` turn has to sit between the two. For a tool loop, the valid sequence in each round is the assistant's `tool_use` blocks, then one user message containing every `tool_result` from that round, then the reminders.